**Can I pass parameters to an MCP headers helper in Claude Desktop on 3P? Thinking of handing it the client secret that way.**

Parameters yes, the secret no. `headersHelperArgs` on a `managedMcpServers` entry is a string array passed to the `headersHelper` script in order, one argument per item. Leave it unset and the script runs with none.

```json
"headersHelperArgs": ["--env", "prod"]
```

An argument can't be empty, and it can't contain a double quote, a percent sign or a control character. Keep secrets out, since arguments are visible in the app log and to other processes on the device. By default, a value delivered by a bootstrap server also needs the user's approval, unless machine-scoped device management set that server's address.